**A large comparison table: decide in thinking, write once**

For a large comparison table, useful thinking confirms what was asked, checks the input figures and fixes the columns and hard judgment calls. Filling in every cell during reasoning and repeating it in the reply doubles the turn and yields nothing better. Anthropic's long-output note for Claude Fable 5.1 at `xhigh` or `max` effort asks for this split, "using the reasoning space to reason and the output space to write an output." The same guidance covers multi-section documents, datasets and complete code files.